A newly hired junior attorney at a food distributor is handed a four-page letter from a competitor and told to summarize it. He isn't sure which details matter.

Step 1 of the `/demand-received` skill, in the litigation-legal plugin of Anthropic's claude-for-legal repository, tells Claude to extract a fixed set of fields from a demand letter. These are the sender (entity, signer, and counsel if an outside firm signed), the recipient entity or person at the company, and the delivery method. Claude also records date received versus date signed, the demand type, and the specific asks, meaning what the sender wants and by when. The remaining fields are the facts alleged, the legal basis (statutes, contract provisions and theories cited), the threats about what follows non-compliance, and the settlement-communication framing. Running the skill on the letter is meant to give him a summary organized under those headings.